The most recently created dream comes first when an application enumerates a workspace's dreams in Claude Managed Agents. Dreams (research preview) are jobs that rebuild an agent's memory store. Results are paginated through the `page` cursor, with 20 as the default `limit` and 100 as the largest allowed value. Archived dreams are left out unless the request sets `include_archived` to `true`. The Python SDK method behind this is `client.beta.dreams.list`, shown here at the maximum `limit`:

```python
for listed_dream in client.beta.dreams.list(limit=100):
    print(listed_dream.id, listed_dream.status)
```